An interior designer at a small studio asks Claude for examples of mid-century lounge chairs, and pictures show up in the conversation. Her business partner, who pays for the studio's Claude Team plan, is curious where those pictures come from and which company's rules cover the lookup.

Claude's image search results are powered by Bing Image Search, and data sent to Bing is subject to Microsoft's privacy policy. Bing gets generic search requests that Claude builds from the query rather than the designer's prompt, plus anonymized click data if she clicks a URL associated with an image. The studio sees these results because image search is enabled by default on Team plans. An Enterprise organization has it off until an Owner or Primary Owner enables it in Organization settings > Capabilities.